Retyping a long hash by hand, dropping colons and lowering capitals, is how an IT technician at a school district has been identifying certificates. She looks after the Claude Enterprise MCP tunnel behind a bus-route assistant and is about to replace its certificate authority (CA), which begins with writing down the old CA's SHA-256 fingerprint.

One pipeline does the whole job. Run it from the directory that holds `ca.crt`, in a terminal with OpenSSL 3:

```bash
openssl x509 -in ca.crt -noout -fingerprint -sha256 | cut -d= -f2 | tr -d : | tr A-F a-f
```

`openssl x509` prints the fingerprint, and `cut -d= -f2` keeps the part after the equals sign. Then `tr -d :` removes the colons, and `tr A-F a-f` lowers the letters. The result is lowercase hex with no colons, ready to record.